# Retrospective: A Claude Tag Bundle That Reached Too Many Channels

**Background.** In this example scenario, a Claude Enterprise organization used the beta Claude Tag API to attach Bundles, which are named sets of access for Claude, to Slack. One Bundle held sensitive credentials meant for two private channels.

**What happened.** To save a step, an engineer attached the Bundle once at the workspace level. He took the `slws_` ID from the List Slack Workspaces endpoint and sent it with the Python SDK:

```python
import anthropic

client = anthropic.Anthropic()

target = client.beta.organization.claude_tag.bundles.targets.create(
    "capp_011CZkZjLP1cWxj5EtMmdgbq",
    target={
        "type": "slack_workspace",
        "slack_workspace_id": "slws_011CZkZnWa7xPc3uJfZe5LgT",
    },
)
```

The request worked as designed. Claude Tag told the sessions running in the workspace that their access had changed, as it does after channel and workspace attachments alike.

**Why the reach was wrong.** A workspace attachment extends to the workspace's channels, public ones included, and a channel's members can use its Bundles through Claude. Members of public channels could therefore use the sensitive Bundle by way of Claude.

**What was right.** A Bundle was the correct tool. Giving Claude the same access in several channels is a main use for one, and so is giving it across a workspace. The error was the kind of attachment chosen for sensitive access.

**Fix.** The team detached the workspace attachment, using its ID along with the Bundle's ID; running sessions might keep a Bundle's plugins and instructions after a detach. The team then attached the Bundle to each private channel with a `slack_channel` target.

**New rule.** Sensitive Bundles are attached only to private channels.